**Counting events: why requests and Activity Feed entries don't match one to one**

A script that manages Claude Tag through the Claude Tag API (beta, Claude Enterprise organizations only) may log a number of requests that differs from the number of Activity Feed events. With the Compliance API on, an action falls into a group by how many events it records.

| Action | Events recorded |
| --- | --- |
| Any `GET` request | None |
| A request refused before anything is stored | None |
| A request that changes nothing and sends no secret | None |
| Attaching a Bundle with the API | `ccr_agent_proxy_profile_bound` only |
| Setting up a Slack channel | `ccr_agent_created` and `ccr_agent_slack_binding_created` |
| Adding a Bundle credential, deleting it, or changing its hosts | A credential event and a rule event |
| Removing a channel that has Bundles attached | `ccr_agent_deleted`, with no event for each Bundle |

Three rows deserve a closer look.

The no-change row has an exception. A request that sends a secret is not covered by the rule that unchanged requests go unrecorded.

The setup row holds for a request that returns a channel setup error. That request set the channel up first, so both events exist, each with the channel's agent ID in `agent_id`.

The removal row breaks any attempt to balance attachments against detachments. Suppose three Bundles were attached to a channel, giving three `ccr_agent_proxy_profile_bound` events, each with the agent ID in `scope_id` and the Bundle's `id` in `profile_id`. Removing the channel detaches all three without three matching `ccr_agent_proxy_profile_unbound` events, so count `ccr_agent_deleted` as the detachment of every one.

For a host change, the pair is `ccr_agent_proxy_credential_updated` (name, hosts, or `auth`) and `ccr_agent_proxy_rule_updated` (a credential's hosts or paths, or a domain entry).